**Do paused workflow runs use up my session's quota, or only the ones doing work?**

Idle runs count too. A Claude Managed Agents (beta) session can have 10 dynamic workflow runs open at once by default, and a run that has gone idle, at the budget or after an interrupt, is still open. With seven idle runs and three running, the session is at the cap and the next start is refused with `max_workflow_runs_error`. The server sets this limit and you can't configure it.

The cap applies to simultaneous runs only. A session may start any number of runs over its whole life. To make room, ask the agent to stop runs you no longer want, or wait for `workflow_run.status_ended`, knowing that a paused run might not end by itself.